A developer at a startup that digests court filings for journalists has gathered a set of filings with editor-corrected summaries. His app calls the Claude API directly through the Python SDK with `client.messages.create()`, and he is looking for the place to submit his examples so the model can be trained on them.

What he wants is fine-tuning, which retrains Claude on a custom dataset so that it adapts to a particular use case. At present, fine-tuning Claude is available only through Amazon Bedrock, so the training has to go through Bedrock and not through his direct API integration. His existing material suits the task, because a fine-tuning dataset for legal summarization should hold original documents alongside corrected summaries. More details are in the AWS launch blog: https://aws.amazon.com/blogs/machine-learning/fine-tune-anthropics-claude-3-haiku-in-amazon-bedrock-to-boost-model-accuracy-and-quality/.